**When your `CLAUDE.md` instructions are uploaded with Claude Code feedback**

Your `CLAUDE.md` instructions are part of the system prompt, and since August 7, 2026, that system prompt can be uploaded with feedback if you consent. The same upload carries the tool definitions and model parameters from the most recent request. Redaction of secrets was unchanged, and an oversized upload loses these model-setting fields ahead of anything else. Claude Code 2.1.224 made this change to the transcript share in the feedback survey.